**Editing what a deployment says at the start of every run**

Suppose a Managed Agents deployment should begin its runs with a different request. In a repo-based setup, that starting message is plain Markdown placed below the YAML frontmatter of the deployment's file, so the change is a text edit there. The frontmatter above it holds the body for creating the deployment. A file such as `deployments/nightly.md` has this structure, and `ant apply` (Anthropic's `ant` CLI, version 2.18.0 or newer) syncs it to the Claude API.